**Our runbook draft saves a plain `pg_dump` file before upgrading self-hosted Claude Managed Agents. A reviewer flagged it. What's wrong?**

The dump itself is the problem: it contains all session history in plain text. That's why the upgrade procedure encrypts it with a backup key, using the `age` encryption tool (version 1.4.0 or later). If no backup key exists yet, generate the pair:

```bash
age-keygen -o cma-backup.agekey
age-keygen -y cma-backup.agekey > cma-backup.agepub
```

The first line writes the private key to `cma-backup.agekey`. The second produces the matching public key, `cma-backup.agepub`. Your runbook's backup step should then pipe the `pg_dump` output through `age`. Keep the private key apart from the backups, since a restore is impossible without it.